An IT administrator named Bogdan distributes managed settings for Claude Code, the centrally controlled configuration, to his company's Windows laptops. Many developers there do their work inside the Linux environment that runs on Windows. He would rather not maintain a second copy of the same configuration for that side.

Since Claude Code 2.1.118, he has an alternative. WSL on Windows can inherit the Windows-side managed settings. The behavior is controlled by a policy key named `wslInheritsWindowsSettings`.

The direction of the inheritance is from Windows to WSL: the settings live on the Windows side, and Claude Code running in WSL takes them from there. Bogdan uses the `wslInheritsWindowsSettings` key in his policy and makes sure that the developers run version 2.1.118 or later, where the key was introduced.